The status light on a ferry operator's timetable assistant stays green even after a colleague deleted two route documents. Its health check sends the stored IDs to the Claude Files API list endpoint as `ids[]` query parameters and treats any successful response as proof that everything is there.

That assumption is the bug. When an ID in `ids[]` matches no file in the workspace, the request still succeeds: the API omits that ID from the `data` list and returns no error. The gap shows only when you compare what you asked for with what came back. In Python, with both collected as lists of ID strings:

```python
missing = set(requested_ids) - set(returned_ids)
```

One comparison covers the whole request, since an `ids[]` response is always a single page and takes up to 100 IDs.